**Q: The app we automate gets redesigned constantly, though the task never changes. How should Claude use our recorded demonstration in that situation?**

Goal-oriented playback fits that case. Anthropic's May 13, 2026 article "Best practices for computer and browser use with Claude" describes it as one of three strictness modes for the playback prompt, and as useful when the UI changes frequently but the goal stays the same. Claude is told to focus on the end result and to treat the recorded steps as hints rather than instructions. For this mode Anthropic suggests having a model summarize the recorded demonstration, then passing that summary to the computer use model. The recommendation applies to the Claude 4.6 family (Opus 4.6, Sonnet 4.6, Haiku 4.5) and Opus 4.7.